**How much agent setup is lost by changing sandboxes?**

Little of the work put into an agent has to be redone when its tools start running on your infrastructure instead of Anthropic's. In Claude Managed Agents (beta), the model, prompt, and tools defined on the agent remain valid, and so do its skills and MCP servers. One item depends on the platform: users of Claude Models on Google Cloud (Anthropic managed) and Claude Platform on AWS leave their memory stores behind, while elsewhere the stores come along. This is the carry-over for a switch from a cloud environment to a self-hosted sandbox.